The Claude Code VS Code extension lets you work with Claude from inside VS Code. It has two prerequisites: you install the extension, and you sign in. After that, you can chat with Claude, add files to the conversation, and switch models. You can also review the edits Claude makes and undo them, manage your sessions, and connect other tools, namely MCP servers, plugins, and Chrome.